A developer comparing several hosting providers for agent sandboxes wonders whether he must create a new agent and work queue for each provider he tries.

In anthropics/claude-quickstarts he does it once. The Cloudflare Containers demo and the other webhook-started providers, five in all, share one directory. From `managed-agents/self-hosted-sandboxes/webhook-demo/`:

```sh
ant apply .
jq -r '.resources["./environments/webhook-demo.yaml"].id' claude-lock.json
```

`ant apply` reads the agent from `agents/webhook-demo.md` and the self-hosted environment from `environments/webhook-demo.yaml`, shows the plan, and creates both once he approves. It records their IDs in `claude-lock.json`, and the `jq` line prints the `env_...` ID. He then mints a key for that environment in the Console, under Environments, then the environment, then Keys.